Hannah has to give a toast at her brother's wedding next month. She has heard that Claude can be given a saved folder of instructions, and she wonders whether she should set one up with the family anecdotes and the tone she wants before asking for a draft.

She doesn't need to. That saved folder is a custom skill: a `SKILL.md` file of instructions, with optional scripts and reference files, that Claude loads when a task matches the skill's description. A skill pays off when Claude does a task repeatedly and the result should come out the same way every time. It isn't the right tool for a one-off task.

For a single toast, Hannah should describe what she wants in the conversation instead: who the couple are, which stories to include, how long it should run and how warm or funny it should be.